# Code Review: A Streaming Chat Turn in Go

A pull request adds streamed replies to a chat program built on the Anthropic Go SDK for the Claude API. Here `client` comes from `anthropic.NewClient()` and `messages` is the `[]anthropic.MessageParam` history. The submitted code:

```go
stream := client.Messages.NewStreaming(context.TODO(), anthropic.MessageNewParams{
	Model:     anthropic.ModelClaudeOpus5_6,
	MaxTokens: 1024,
	Messages:  messages,
})
for stream.Next() {
	event := stream.Current()
	fmt.Printf("%+v\n", event)
}
```

**Comment 1: stream errors go unnoticed.** Nothing inspects `stream.Err()`. Test it after the `for stream.Next()` loop finishes.

**Comment 2: whole events are dumped where text was wanted.** To show text, match the event against `anthropic.ContentBlockDeltaEvent`, match its `Delta` against `anthropic.TextDelta`, and print the `Text` field. Both matches go through `.AsAny()`.

**Comment 3: the reply never reaches the history.** A multi-turn chat resends the full slice, including Claude's earlier replies. Build the complete message by starting from `anthropic.Message{}` and calling `Accumulate` with every event, handling the error it returns. Afterwards, append `message.ToParam()`.

Suggested replacement for the loop:

```go
message := anthropic.Message{}
for stream.Next() {
	event := stream.Current()
	if err := message.Accumulate(event); err != nil {
		panic(err)
	}
	switch eventVariant := event.AsAny().(type) {
	case anthropic.ContentBlockDeltaEvent:
		switch deltaVariant := eventVariant.Delta.AsAny().(type) {
		case anthropic.TextDelta:
			print(deltaVariant.Text)
		}
	}
}
if stream.Err() != nil {
	panic(stream.Err())
}

messages = append(messages, message.ToParam())
messages = append(messages, anthropic.NewUserMessage(
	anthropic.NewTextBlock("My full name is John Doe"),
))
```

Note the placement of `Accumulate`: it runs before the switch, so it receives all events and not only the text deltas. After the two appends, `messages` is ready to be sent in full on the next request.